**We log session configs from a Go service. For overridden Managed Agents sessions, should I rebuild the final config myself from the agent plus our overrides?**

There's no need. The create response in Claude Managed Agents (beta) already contains the resolved result. Its `agent` object, named `Agent` in Go and C#, reflects the configuration that the session runs with once the `agent_with_overrides` values have been applied, so a replaced model or cleared system prompt shows up there as such.

The same object keeps the link to the origin. Its `id` and `version` (`ID` and `Version` in Go and C#) still identify the base agent and the version that the overrides were applied to. Logging those two alongside the resolved fields lets you trace each session back to its agent, including when the request omitted the version and used the latest one.